Who wrote an AI impact assessment, when, and whether it is still DRAFT or already APPROVED are all visible at the top of the document. The same block names the system owner and the AI governance reviewer, gives the governance tier as Standard, Elevated or High, and shows the track as Fast track or Full assessment. Above all of this sits a work-product header whose form depends on the user's role. These fields make up the header of the default template in aia-generation, a skill of the ai-governance-legal plugin in anthropics/claude-for-legal.